**Q: We route mid-conversation between Claude Opus 5 and Claude Fable 5.2. Does the reasoning survive a switch, or will requests error out?**

Reasoning survives in one direction only. Claude Fable 5.2 can read thinking blocks from Claude Opus 5, so a conversation that goes from `claude-opus-5` to `claude-fable-5-2` retains what was reasoned earlier.

Going the other way, Claude Opus 5 can't read blocks from Claude Fable 5.2. This doesn't cause an error: the API removes those blocks before they reach the model, and the request succeeds. You aren't billed for the dropped blocks. The practical effect is that Claude Opus 5 handles the turns after the switch without the reasoning that Claude Fable 5.2 produced.